**Porting a Claude Tag allow-to-block update from Python to another language**

Code that flips a Bundle's domain entry between allow and block has to send ports, methods, and path patterns with the new action, and the identifiers vary by SDK. Ruby calls the list of methods `http_methods`. Rust names the enclosing object `request_match`. Java and PHP write the pattern list as `pathPatterns`. C# and Go capitalize everything: `Match`, `Ports`, `Methods`, and `PathPatterns`. All of these correspond to `match`, `ports`, `methods`, and `path_patterns` in Python and in the Claude Tag API itself, which is a beta limited to Claude Enterprise organizations.